**Renewing your own MCP tunnel server certificate**

Server certificate renewal on a Claude Enterprise MCP tunnel replaces a certificate that you issued, either ahead of its expiry date or to add a hostname. It has four steps:

1. Issue a new `tls.crt` and `tls.key` from your certificate authority (CA).
2. Check the new certificate, and continue only if it passes.
3. Write both files to each install.
4. Confirm that the proxy loaded the certificate.

The proxy loads the new certificate with no restart.